On Claude Platform on AWS, data residency is available in the Messages API and in Managed Agents, and the model list is the same for both. A developer can use `inference_geo`, which sets where inference runs, with Claude Fable 5.2, Fable 5.1, Fable 5, Opus 5.6, Opus 5.5, Opus 5, Opus 4.8, Opus 4.7, Opus 4.6, Sonnet 5.6, Sonnet 5.5, Sonnet 5, Sonnet 4.6 and Haiku 5.5. The list contains no Claude Mythos model. Workspace geo, the setting for data at rest, is not configurable there.